Converting a model to GGUF for local deployment is one feature advertised in a Claude marketplace listing for a plugin that works with the Hugging Face ecosystem. That listing also names multi-GPU support, tools for estimating cost, monitoring of training in real time, and automatic saving of models to the Hugging Face Hub. These are given as key features of Hugging Face Skills.